# Code review: test fixtures for TypeScript Agent SDK tool inputs

A pull request adds sample inputs for four built-in tools of the TypeScript Agent SDK.

```typescript
const grep = { pattern: "TODO", output_mode: "count", "-o": true };
const notebook = { notebook_path: "report.ipynb", cell_id: "c1", edit_mode: "delete" };
const search = { query: "ripgrep changelog", allowed_domains: "github.com" };
const workflow = { name: "audit", args: "[\"a.ts\"]", resumeFromRunId: yesterdaysRunId };
```

**`grep`:** `Grep` is the ripgrep-based regex search tool. Its `"-o"` flag prints only the matched parts of each line and requires `output_mode: "content"`. Neither of the other modes, `"count"` and `"files_with_matches"`, satisfies that requirement.

**`notebook`:** `NotebookEdit` edits Jupyter notebook cells. `NotebookEditInput` marks `new_source` as required alongside `notebook_path`, so this fixture doesn't match the type. The value `"delete"` is valid for `edit_mode`, as are `"replace"` and `"insert"`. The fields `cell_id` and `cell_type` (`"code"` or `"markdown"`) are optional.

**`search`:** `WebSearch` searches the web and returns formatted results. Its optional filters, `allowed_domains` and `blocked_domains`, are arrays of strings. Write `["github.com"]`.

**`workflow`, first problem:** `Workflow` (Agent SDK v0.3.149 and later) runs a script that orchestrates subagents, and it exposes `args` to that script as a global of the same name. Arrays and objects must be actual JSON values, so replace the encoded string with `["a.ts"]`. The published typings show `args` as an object map, yet any JSON value is accepted.

**`workflow`, second problem:** `resumeFromRunId` takes the run ID of an earlier `Workflow` invocation and works in the same session only, so `yesterdaysRunId` must not come from a different session. On a resume, completed `agent()` calls with unchanged inputs usually return cached results while the rest run live.